**I switched my Rust code to `client.beta().messages()` for a Claude beta feature. I assumed the params type would be the usual name with `Beta` in front. Which type do I import?**

The name stays `MessageCreateParams`, but the module changes. The `client.beta().messages()` methods take types from `anthropic::types::beta::messages`. Most of those carry a `Beta` prefix, like `BetaMessageParam`, and `MessageCreateParams` is an exception. Import it from the beta module instead of `anthropic::types::messages`:

```rust
use anthropic::types::beta::messages::{BetaMessageParam, MessageCreateParams};

let params = MessageCreateParams::new("claude-opus-5-6", [BetaMessageParam::user("Hello")], 16000);
let message = client.beta().messages().create(params).await?;
```

When you move existing code over, check which module your `MessageCreateParams` import points to. You also need `add_beta()` for whichever beta feature you use. The Rust SDK itself is in beta.